**Turning two grader scores into one**

A prompt evaluation for Claude that uses two graders ends up with two numbers per test case. One is the model grader's score, read from the `"score"` key of what `grade_by_model(test_case, output)` returns. The other is the code grader's 10 or 0 from `grade_syntax(output, test_case)`. Adding them and dividing by 2 is a simple way to merge them, and this Python code goes inside `run_test_case`.

```python
model_grade = grade_by_model(test_case, output)
model_score = model_grade["score"]
syntax_score = grade_syntax(output, test_case)

score = (model_score + syntax_score) / 2
```